**What the reviewer can see, and what screens tool output**

A maintainer of an open-source library lets Claude Code work through contributors' issues in auto mode, where a classifier model reviews actions instead of him. He wants to know what informs those reviews and whether anything examines the text that tools bring back.

In Claude Code's own classifier requests, the classifier sees inputs that include user messages, his CLAUDE.md content, and tool calls. Some read-only lookups, such as file reads, are left out of those tool calls. What he types and what he writes in CLAUDE.md therefore reach the classifier, while he can't count on it knowing which files Claude read.

Tool output has its own layer. A separate server-side probe scans incoming tool results and flags suspicious content before Claude reads it.